**Q: I assumed the Claude Agent SDK hands my store the finished transcript once the query ends. Is that how writes work?**

No. The SDK calls your `SessionStore`'s `append` method while the query is running, and each call carries a batch of transcript entries. `append` is one of the two required methods of the adapter that mirrors transcripts to your backend, so design it to add a batch to what is already stored under the key:

```typescript
append(key: SessionKey, entries: SessionStoreEntry[]): Promise<void>;
```

That is the TypeScript signature, and the Python method is also named `append`. The entries are JSON-safe objects, and each one corresponds to one line in the local JSONL transcript file. The `key` identifies which transcript the batch belongs to.